`local.roles` is the map that drives role creation for retained data in `customer-bucket-setup.tf`, the Terraform file for a customer-held Amazon S3 bucket under Enterprise Frontier Safeguards (EFS) on Claude Platform. Its keys are `ingest`, `read`, `maintenance`, `media-erasure` and `verify`. One resource loops over the map, builds each name from the key, and waits for the bucket policy before creating anything. This excerpt omits the trust policy:

```hcl
resource "aws_iam_role" "anthropic" {
  for_each   = local.roles
  depends_on = [aws_s3_bucket_policy.retention]

  name        = "anthropic-efs-${local.role_digest}-${each.key}"
  description = each.value.description
}
```

Anthropic's published copy is meant for review only. A customer deploys only the file obtained from the Claude Console.